Package registries and an agent's MCP servers each have their own switch in a Claude Managed Agents environment that denies network access by default. Both switches start off. Flipping them does nothing for web lookups, so with the block below an agent can reach PyPI, npm and its configured MCP endpoints while `web_search` and `web_fetch` have no host to use.

```json
{
  "networking": {
    "type": "limited",
    "allow_package_managers": true,
    "allow_mcp_servers": true
  }
}
```

The registry switch is `allow_package_managers` and the MCP switch is `allow_mcp_servers`; the default for each is `false`.